**Q: My team already runs most things on AWS, and I've heard Claude is offered through Amazon Bedrock. I'm completely new to this. Where do I actually go first?**

Go to the Amazon Bedrock console. That console is the starting point for using Claude, Anthropic's family of models, in Amazon Bedrock. It is also the place where you request access to the Claude models, so getting started and asking for model access both happen in the same location. Your first move is to visit the Amazon Bedrock console, and the next is to request Claude model access there.